# Minutes: go or no-go meeting for an EFS bucket

**Topic:** assigning a tested Google Cloud Storage bucket to workspaces under Enterprise Frontier Safeguards (EFS, in beta).

**1. Organization.** Every workspace needs its own assignment, through the Claude Console's Data retention page or the Admin API's `POST /v1/organizations/workspaces/{workspace_id}`. After the first successful save, create or attach, the storage destination can't be deleted and no other Anthropic organization can use the bucket for customer-owned storage. *Action:* Dana verifies that the Console session, or the key or token, belongs to the organization that owns these workspaces.

**2. Scale.** Anthropic limits the number of buckets and of workspaces. Above a limit, data doesn't arrive and the Console stays silent. *Action:* Lee discusses the planned workspace count with the Anthropic account team first. Noted for completeness: organizations on Claude Models on Google Cloud (Anthropic managed) with Legacy Zero Data Retention must also talk to that team, since Sealed Safety Data might initially go to Anthropic-managed storage.

**3. Keys.** A proposal to reuse the bucket's own key as the workspace's customer-managed key was rejected. The two should differ, and attaching a customer-managed key to a workspace can't be undone.

**4. Review.** EFS keeps Anthropic Human Review off, so the team reviews Safety Cases itself. These and Transcripts are unsealed and readable. *Decision:* one bucket serves both **Sealed Safety Data storage** (`safeguards_storage`) and **Safety Case and Transcript storage** (`transcripts_storage`).

**5. Organization-level blockers.** Two API errors were reviewed in advance. `workspace_policy_violation` appears when the organization's policy refuses the request, for instance by requiring Anthropic Human Review, and the policy has to change first. `baa_confirmation_required` appears when an organization has a Business Associate Agreement. EFS is then turned on in the Console, with the checkbox about protected health information selected. *Action:* Sam checks whether either applies.